**Enterprise Admin Console: which Claude Desktop fleets can move to it**

The Enterprise Admin Console can take over a Claude Desktop fleet that is currently configured through MDM, a bootstrap server, or in-app configuration. The fleet keeps its existing inference provider after the move, with one exception: that guarantee does not apply when the provider is the Claude API. Two things come before the migration itself. The administrator requests an organization and connects an identity provider. After that, the administrator tries the migration steps on a test device.